HR teams that need to benchmark pay against market data, whether for a new hire, for retaining current employees or for planning equity, can use a skill Anthropic publishes for that work. It covers benchmarking, the placement of employees within pay bands, and equity modeling. The skill is called comp-analysis, and its file is `human-resources/skills/comp-analysis/SKILL.md`, part of the HR plugin in the anthropics/knowledge-work-plugins repository on GitHub.